Halfway through setting up a Zoom app for her design studio, Mei must decide which permissions to request. She is also tempted to copy URL paths out of a sample workflow she found in the same folder tree.

The Whiteboard reference in the Zoom plugin, a partner-built Claude plugin in Anthropic's knowledge-work-plugins repository, addresses both points. It notes that Zoom Whiteboard API scope names, which identify the permissions a call needs, are defined per operation and are frequently granular. Mei should therefore check the exact scopes on the Zoom API Hub page for each operation before implementation.

For paths, she should use the reference itself, `skills/rest-api/references/whiteboard.md`, which is meant for endpoint discovery and inventory. The rest-api skill's `../examples/` folder is for orchestration patterns, and the reference says not to treat it as the canonical source of path names.